Tomas, a developer, handed in a secret for Claude Code sessions yesterday, and today it is gone. His colleague Mei never got to submit hers, because her link stopped working. Their manager wants to know what happened in each case.

The Compliance API feed (`GET /v1/compliance/activities`) separates these two endings of an agent proxy provisioning link, the one-time link an owner generates so a teammate can submit a credential.

For Tomas, the type to check is `ccr_agent_proxy_provisioning_credential_rejected`. It means an organization owner rejected the submitted credential, which deletes the credential and its disabled rule and revokes the link. The owner appears as the actor, and the submitter is recorded for attribution.

For Mei, the type is `ccr_agent_proxy_provisioning_link_revoked`, recorded when an organization owner revokes a link that is still unfilled.